`platform_user_id`, `actor_sub` and `account_id` are reserved claim names in the Claude Tag identity token, the JWT presented through Federated agent access. None of them appears in any token, so rules must not depend on them. The token likewise has no claim naming the person behind a request and carries no `groups`, `roles` or `scope` claims. Whenever a claim is absent, it is left out of the payload entirely and never sent with an empty value.